**Wiring up a status panel and a cancel button**

A translation bureau's internal tool launches big glossary-consistency checks. The developer needs two interface pieces: a panel showing what the check is doing, and a button for project managers who launched it on the wrong client folder.

The checks are workflow runs in Claude Managed Agents (beta, header `managed-agents-2026-04-01`), meaning executions of a program that the agent wrote to run many agents and combine their results. For the panel, read the session's event stream, which is where you follow runs. Events such as `workflow_run.created` and `workflow_run.status_ended` arrive there. For the button, the way to stop a run is to ask the agent to stop it. The cancel button therefore sends the agent a message along the lines of "Stop the glossary check that is running."